**Q: Which figures does my book-of-record choice in `/pre-meeting` control?**

It controls the group that the custodian shares with the portfolio platform. The `/pre-meeting` skill in Claude for Financial Advisors lists four sets of figures:

- Total account value, market value of securities, and cash and cash investments, per account and in total, with the as-of date of those balances.
- Top holdings by market value, with any flag that a price is stale or unavailable.
- Unrealized gain/loss per account and for each position with an unrealized loss, plus realized gain/loss for the review window, split into short- and long-term.
- Completed deposits, withdrawals and distributions in the review window, with large ones called out.